Each time a build of an airline's crew-scheduling plugin is uploaded, staff say the plugin vanishes for a while. The organization has content scanning on, and the plugin follows its newest version.

A version uploaded through the Claude Enterprise Plugins API never waits for its content scan, which runs in the background. When the upload becomes the served version, members lose the plugin until its `content_scan` reads `completed` with `pass` or `warn`. An earlier version is not served instead.

To keep members on the current version during the scan, pin the organization-owned plugin first: send `POST /v1/organizations/plugins/{plugin_id}` with the current version as `served_version_id`. Later uploads are then stored but not served until chosen, so the developer can read the new version's scan result and promote it afterward. A pin cannot be undone.